**Clarifying questions and plans in Cowork**

Cowork, a workspace in Claude, may not start reconciling the moment it receives the first prompt. Claude may first ask clarifying questions about the user's accounts and then build a plan. That plan appears in the sidebar, where the user can review it. The questions and the plan help Claude reconcile more thoroughly and produce a more complete output.